To change how many turns run at the same time on a self-hosted Claude Managed Agents server, first check which store it uses. With `store.backend: postgres`, each server runs up to 128 turns at once by default, and the number can be as low as `1`; the control is `scheduler.max_concurrent_turns` (`CMA_SCHEDULER__MAX_CONCURRENT_TURNS`). With `store.backend: memory`, up to 64 sessions run a turn simultaneously by default, and `0` removes the cap; the control there is `limits.max_active_sessions` (`CMA_LIMITS__MAX_ACTIVE_SESSIONS`). Neither setting applies to the other store.